**I'm new to pushing our Claude Desktop settings from a pipeline, and the JSON file is long. When the Admin API rejects it with a 400, how am I supposed to find the bad line?**

The response tells you. When the Admin API's `desktop_config` endpoint, which holds the Enterprise Admin Console configuration for Claude Desktop, refuses a document with `400`, its message gives both the field at fault and the rule that the field broke. An example looks like this:

```
config.inference.baseUrl: must not embed credentials in the URL
```

The text before the colon is the field, and the text after it is the rule. To see the message with curl, use `--fail-with-body`, which needs curl 7.76 or later. The older `--fail` flag discards it. A refused write stores nothing.